Ratio columns for 260/280 and 260/230, together with the headers "A260", "A280", "Nucleic Acid Conc." and "Sample Name", mark a file as a NanoDrop export. NanoDrop is a Thermo Fisher line listed under UV-Vis spectrophotometry. This set of columns is the pattern used when Anthropic's instrument-data-to-allotrope skill, in the Bio-Research plugin, tries to detect the instrument type from what a file contains.